**Decision guide: choosing a model for an agent that uses async tools in Claude Managed Agents**

A session with async tools lets a Claude Managed Agents agent carry on working and answer your messages while its tool calls run. The feature is in beta and is reached through the Managed Agents API on three platforms: the Claude API, Claude Platform on AWS, and Claude Models on Google Cloud (Anthropic managed). Model support differs between them, so settle the platform before the model.

*If the agent runs only on Claude Platform on AWS,* pick one of 11 models:

- Fable: Claude Fable 5.2, Claude Fable 5.1, Claude Fable 5
- Opus: Claude Opus 5.6, Claude Opus 5.5, Claude Opus 5, Claude Opus 4.8
- Sonnet: Claude Sonnet 5.6, Claude Sonnet 5.5, Claude Sonnet 5
- Haiku: Claude Haiku 5.5

*If the same agent has to work on all three platforms,* use that list again. Each of those 11 models is also supported on the Claude API and on Claude Models on Google Cloud (Anthropic managed).

*If you want a Claude Mythos model,* the choice narrows to two platforms. Claude Mythos 5.2, Claude Mythos 5.1 and Claude Mythos 5 support async tools on the Claude API and on Claude Models on Google Cloud (Anthropic managed). None of the three is a supported model on Claude Platform on AWS.

*If every tool call is short,* the model question may not arise, because a session without async tools is simpler. Developers who run their own tool loop should look at async tools on the Messages API instead.